Archives such as `.zip` and `.tar.gz` are among the file types that Claude Managed Agents (beta) supports. An archive is mounted in the session sandbox like any other file resource, and the agent can extract it using bash. In this Python SDK example, `file` is an archive uploaded through the Files API, and `agent` and `environment` already exist:

```python
session = client.beta.sessions.create(
    agent=agent.id,
    environment_id=environment.id,
    resources=[
        {"type": "file", "file_id": file.id, "mount_path": "/project.zip"},
    ],
)
```

The agent finds the archive at `/mnt/session/uploads/project.zip`.